Telemetry variables can go missing in Claude Code even though a managed source sets them. This happens when a source that Claude Code did not select as its managed source delivers a particular credential key: its own `OTEL_EXPORTER_OTLP_*`, `OTEL_LOG_*`, `OTEL_LOGS_EXPORTER`, `ENABLE_BETA_TRACING_DETAILED` and `BETA_TRACING_ENDPOINT` values don't land, and sources ranked below it are blocked from supplying them. Had that source been the selected one, its telemetry values would apply. The key that claims the telemetry group this way is `otelHeadersHelper`.